# SDK, `ant` CLI and curl side by side for federated WIF administration

A workload that manages Workload Identity Federation (WIF) through the Claude Admin API starts with an identity token (a JWT) and needs an access token with the `org:admin` scope. The three clients get there differently.

| | Anthropic SDK | `ant` CLI | curl |
|---|---|---|---|
| Who exchanges the JWT | The client | The client | Your script |
| Where settings come from | Environment variables or explicit constructor arguments | Environment variables, flags or a federation profile | Your own token exchange request |

The SDK and CLI exchange the identity token on the first request. Before the access token expires, they read the identity token again and repeat the exchange. A curl workload uses the same token exchange as any other federated workload and sends the short-lived result in the `authorization: Bearer` header.

Both the SDK (constructed with no arguments) and the CLI read these variables:

```bash
export ANTHROPIC_FEDERATION_RULE_ID=fdrl_...
export ANTHROPIC_ORGANIZATION_ID=00000000-0000-0000-0000-000000000000
export ANTHROPIC_SERVICE_ACCOUNT_ID=svac_...       # the rule's target
export ANTHROPIC_IDENTITY_TOKEN_FILE=/path/to/jwt  # or ANTHROPIC_IDENTITY_TOKEN
unset ANTHROPIC_API_KEY ANTHROPIC_AUTH_TOKEN
```

The `unset` matters because both variables outrank federation. The CLI's flag alternatives are `--federation-rule`, `--organization-id`, `--service-account-id` and `--identity-token-file`.

The clients diverge on workspaces. A workspace ID is needed only when the rule is enabled for all workspaces or for more than one. In that case the SDK takes `ANTHROPIC_WORKSPACE_ID`. The CLI passes that value into the exchange only through a federation profile, and its `--workspace-id` flag never reaches the exchange. Give the CLI a federation profile that sets `workspace_id`, and put the profile's name in `ANTHROPIC_PROFILE`.